The operations lead at a publishing house sends very long prompts every night and has two complaints: the bill is high and the responses take a while. He asks what can be combined with the large window to ease either problem.

Anthropic pointed to two features in its August 12, 2025 announcement of 1M token context for Claude Sonnet 4. The first is prompt caching: Anthropic said that when long context is combined with it, users can reduce both latency (the wait for a response) and costs. The second is batch processing: the 1M context window can be used with it for an additional 50% cost savings. Of the two, Anthropic tied the latency reduction to prompt caching, while its claim for batch processing was about cost.